Almost half a trillion tokens passed through one AI spreadsheet platform in January 2026. That monthly volume belongs to Shortcut, the first commercial product of Fundamental Research Labs, which works across Excel, Google Sheets, and a standalone web and desktop app. The number appears in Anthropic's case study as one of the lab's results with Claude.